**I'm writing an export job and would like 500 Bedrock Managed Agents sessions per request. What do I set the page size to?**

A page of 500 is not available. On the beta Amazon Bedrock List Sessions endpoint (`GET /anthropic/v1/sessions`), the integer `limit` query parameter sets the maximum number of results per page, and its ceiling is 100. The default is also 100, so leaving `limit` out already gives you the largest page. The parameter is useful for going smaller:

```
GET /anthropic/v1/sessions?limit=20
```

For an export larger than one page, take the `next_page` cursor from each response and pass it in the `page` query parameter of the following request.